# Troubleshooting: missing methods and unexpected types in the Anthropic Rust SDK beta namespace

These entries cover dreams, tunnels and compliance review under `client.beta()` in the Anthropic Rust SDK (anthropic-sdk-rust).

**`update` or `delete` is not found on `client.beta().dreams()`.** Neither exists. The five methods are `create(DreamCreateParams)` for `POST /v1/dreams`, `list(DreamListParams)` for `GET /v1/dreams`, `retrieve(DreamRetrieveParams)` for `GET /v1/dreams/{dream_id}`, and the POST calls `archive(DreamArchiveParams)` and `cancel(DreamCancelParams)`, which append `/archive` and `/cancel` to the dream's path. Expect `Page<BetaDream>` from `list` and `BetaDream` from the rest.

**`update` or `delete` is not found on `client.beta().tunnels()`.** Tunnels lack both as well. The tunnel record is handled by `create(TunnelCreateParams)` (`POST /v1/tunnels`), `list(TunnelListParams)` (`GET /v1/tunnels`), `retrieve(TunnelRetrieveParams)` (`GET /v1/tunnels/{tunnel_id}`) and `archive(TunnelArchiveParams)` (`POST /v1/tunnels/{tunnel_id}/archive`). Only `list` returns `Page<BetaTunnel>`, and the other three return `BetaTunnel`.

**Code expects `BetaTunnel` after a token call.** `rotate_token(TunnelRotateTokenParams)` and `reveal_token(TunnelRevealTokenParams)` belong to `tunnels()`, yet both resolve to `BetaTunnelToken`. Their endpoints are `POST /v1/tunnels/{tunnel_id}/rotate_token` and `POST /v1/tunnels/{tunnel_id}/reveal_token`, so a test stub that expects a GET for revealing has the wrong verb.

**`list` is not found on `client.beta().compliance().review().items()`.** Compliance review items have exactly one method: `retrieve(ItemRetrieveParams)`, which sends `GET /v1/compliance/review/items/{item_id}` and returns a `BetaComplianceReviewItem`.

**`retrieve` is not found on `client.beta().compliance().review().notices()`.** Notices offer `list(NoticeListParams)` and nothing else. That call sends `GET /v1/compliance/review/notices` and returns `Page<BetaComplianceReviewNotice>`.